Can a human sign-off be required before background agents begin working in Claude Managed Agents (beta)? Not as a platform guarantee. You may ask the agent, in its system prompt or in a `user.message`, to outline the phases and agent counts and then pause for your approval, but that only steers its choice and is unenforced. The timing stays with the agent because a workflow run, started under the dynamic workflows feature, has no approval gate in front of it. Amazon Bedrock lacks the `multiagent_20261001` type that the feature depends on.